**Is there anything extra for very old versions? The archive we installed self-hosted Claude Managed Agents from has a number below 0.13.0.**

Yes, one extra set of instructions. For a release earlier than 0.13.0, also follow `CHANGELOG.md` in the 0.13.0 archive. It has to be that archive's copy, so get hold of the 0.13.0 archive even though your target is 0.20.0.

This comes on top of the other changes, including those for upgrades from 0.15.0 or earlier (such as the `cma-onprem` to `cma-server` rename) and from 0.14.0 or earlier (such as the required encryption key). You don't need to install the releases in between.